**Q: Zoom Team Chat reminders: which scopes, and is there an admin flavour?**

There are three reminder endpoints, and none lists an `:admin` variant. The granular OAuth scope reference in the Zoom plugin of Anthropic's knowledge-work-plugins repository gives each a single plain scope. Listing reminders uses `team_chat:read:list_reminders`. Creating a reminder message uses `team_chat:write:reminder`. Deleting a reminder for a message uses `team_chat:delete:reminder`.

An app calling all three endpoints would therefore be working with this set:

```
team_chat:read:list_reminders
team_chat:write:reminder
team_chat:delete:reminder
```

This differs from many other Team Chat endpoints, which appear with both a plain scope and one ending in `:admin`.